**Decision guide: Messages API or Claude Managed Agents when thinking matters**

How much control a project needs over Claude's thinking helps decide between calling the Messages API directly and using Claude Managed Agents. Three questions cover the differences.

**Must your code choose the thinking mode?** The Messages API takes a `thinking` field whose `type` can be `"adaptive"`, `"disabled"`, `"between_tools"` or `"enabled"`, subject to what each model accepts. Managed Agents offers no equivalent. The platform configures thinking itself, and there is no `thinking` field on an agent. Pick the Messages API if the mode has to be your decision.

**Do you need to size a thinking budget?** Extended thinking, which is deprecated, has Claude think against a token budget. On the Messages API it is the `"enabled"` type with a required `budget_tokens`, and models such as Claude Opus 5.5 and Claude Sonnet 5.5 reject it with a 400 error. Managed Agents runs extended thinking only for Claude 4.5 models, and that budget is fixed, so you can't raise or lower it. For all other models it uses adaptive thinking, where Claude determines whether and how much to think.

**Will users read the reasoning?** A Managed Agents session emits an `agent.thinking` event, which is a progress signal with no thinking text inside. It can drive a "working" indicator but not a reasoning panel. On the Messages API, the `display` field governs thinking text. Its default is `"summarized"` on Claude Opus 4.6 and Claude Sonnet 4.6, and `"omitted"` on Claude Opus 5.5 and Claude Sonnet 5.5.

Three answers of "no" mean that thinking poses no obstacle to Managed Agents.